**On Claude Platform on AWS, do agents get a shorter list of region-capable models than ordinary Messages requests? Any other catches?**

The lists are identical. Claude Platform on AWS offers data residency for both the Messages API and Claude Managed Agents on Claude Fable 5.2, Fable 5.1, Fable 5, Opus 5.6, Opus 5.5, Opus 5, Opus 4.8, Opus 4.7, Opus 4.6, Sonnet 5.6, Sonnet 5.5, Sonnet 5, Sonnet 4.6 and Haiku 5.5. With those models, `inference_geo` selects where inference runs, either `"us"` or `"global"`.

The catch concerns workspace geo, the separate setting for where data is stored at rest and where endpoint processing such as code execution occurs. You can't configure it on Claude Platform on AWS, and Managed Agents sessions there run with workspace geo `"us"`.